**Staging and production are separate workspaces for us. Will a `uprof_` ID made with one be rejected by the other?**

Normally it works in both, provided they belong to the same organization. On Claude Platform, a user profile, the record that identifies one end customer's API traffic, belongs to the whole organization rather than to a workspace. Its ID works on requests through any workspace in that organization, so don't create a profile for a workspace. One case is different: a workspace that has a different user profile attached to it. That workspace is the exception to the rule, and you can't replace or remove the attachment.